A product lead has a team ready to build on a new paid interface, but the purchase was never in this year's plan. She asks whether money set aside for one vendor can cover it so that work can begin.

ThoughtSpot, an analytics company, handled a similar purchase through Claude Marketplace, where companies with an Anthropic commitment can direct part of it to partner tools. It applied its purchase of Snowflake's inference API, which runs models like Claude on data inside Snowflake, to its existing Anthropic commitment. Its product team could then start building with the API on budget already set aside. "We applied a commitment we'd already made, so the purchase came out of budget we'd already approved," said Francois Lopitaux, SVP Product Management at ThoughtSpot. As of September 23, 2026, this option was in limited preview and depended on eligibility.